When a service account already has an explicit membership in a workspace and needs a different role there, the Claude API handles the change with a single POST request. The request goes to `/v1/organizations/workspaces/{workspace_id}/service_accounts/{service_account_id}`, with the two placeholders filled by the workspace's ID and the service account's ID. This operation belongs to the beta organization API and is named Update Service Account Workspace Member. It authenticates with an `org:admin` OAuth access token rather than an Admin API key.